**Q: Output files from the decision step of the prior auth skill?**

There are two. Subskill 2 (Decision & Notification) of the Prior Authorization Review Skill, in Anthropic's Claude for Healthcare plugin, writes these files:

```
waypoints/decision.json
outputs/notification_letter.txt
```

`waypoints/decision.json` is the final decision record for the prior authorization request, and `outputs/notification_letter.txt` is the notification for the provider. The decision is finalized only through human action, since the payer professional must explicitly confirm, reject, or override the AI recommendation. The earlier assessment is a separate file, `waypoints/assessment.json`, written by Subskill 1 (Intake & Assessment).